**Red-green-refactor in Superpowers**

Superpowers, a plugin for Claude Code, enforces "red-green-refactor" cycles as its form of test-driven development (TDD). The rule stated in its Claude marketplace listing is that tests must fail before implementation. A test is therefore written and seen to fail first, and the implementation follows. The listing names this cycle as one of the disciplined practices that the plugin enforces.